# Worked Example: One Claude Desktop Rollout, Two Windows Networks

A desktop engineering team is preparing Claude Desktop for Claude for Government. It works through the Windows fleet checklist, which is written for IT administrators and teams like this one to confirm device and policy needs before a push. Part of the checklist concerns the per-device virtual machine used by Cowork, the agentic workspace in Claude Desktop, and by Advanced file analysis in Chat. This example follows the team's packaging decisions.

**Network A can reach `downloads.claude.ai` and is managed with Intune.** The team uses the standard installer together with the install and detection scripts that Anthropic publishes for Intune. The scripts deploy the `.msix` as a Win32 app, which keeps Intune reporting the app as installed after it updates itself. The team also records that, with the standard installer, the app downloads an agent helper named `claude.exe` and puts it under each user's profile, outside the package. This Anthropic-signed executable runs Chat conversations, Cowork tasks and Code sessions, and it connects to the Claude for Government host.

**Network B cannot reach `downloads.claude.ai`.** Here the team deploys the offline installer, which carries the components that the app would otherwise download from that host.

**One identity covers both packages.** The download-site package and the offline installer share the package name `Claude`, the package family name `Claude_pzs8sxrjxfjjc`, and the publisher display name Anthropic, PBC. These values do not change between versions or architectures, so the team records them once for both networks.